**Q: My understanding is that `/math-proof:siege` halts when too few workers in a round produce anything. Correct? What's the exact test?**

Correct; the math-proof plugin calls it the FLOOR rule. Once a round's wave of workers has ended, after its one re-run, the skill takes the last TOTAL line from the bookkeeping script's `answers` command, run over all the wave's query stems. If answered plus partial (unfinished) is smaller than the FLOOR number the script printed with its WAVE verdict, the run stops. The skill's reasoning is that something systematic is wrong and continuing would only spend judge steps on nothing. Screening verdicts do not count against the floor, and the extra-query and commit waves have no floor.